Identity management was "one of the major components we're thinking about," Justin Spratt of the Australian AI and data analytics firm Quantium told Anthropic when asked what holds back wider enterprise rollout of Claude Cowork. Cowork offers agentic capabilities for non-technical knowledge work. Because its capability had increased, Spratt said in the Claude Enterprise Q&A, Quantium was "carefully weighing how we balance this with our trust obligations."